**Fetching a JWT with curl from a Linux Zoom meeting app**

An app that obtains its JWT token through curl needs some extra packages on the build machine. For Ubuntu 22/23, those are libcurl4-openssl-dev, openssl, ca-certificates and pkg-config, installed with apt-get. A CentOS 8/9 host gets its curl support from openssl-devel and libcurl-devel, installed with yum. Both lists appear among the Zoom Meeting SDK dependencies in the Linux reference of the partner-built Zoom plugin, kept in anthropics/knowledge-work-plugins.